**The Softr connector and Softr Studio**

The Softr connector places everything Claude makes into Softr Studio, where it appears exactly like work done by hand, according to Softr's listing in the Claude marketplace. As a result, the listing says, the user and their team can keep editing in the visual builder afterward, and nothing is locked into the chat with Claude.